A finance lead at a cleaning services firm is telling the board how heavily revenue depends on a few clients. One client, which has several accounts grouped beneath it, shows up twice on the list of biggest buyers.

Trap 3 in the QuickBooks report traps file of Anthropic's Small Business plugin explains the duplicate. The QuickBooks sales-by-customer summary returns two rows for any customer with sub-customers underneath it: a summary row for the parent, and a separate total row carrying the same figure. The report's own top-customer list contains both.

Read naively, the customer appears twice in the ranking, and every concentration figure derived from it is overstated. The file notes that this matters most where concentration is reported to a board. The fix is to drop the rows whose metadata type marks them as a total and keep the parent summary row.